`display_name` is an optional body parameter of the Claude API's `POST /v1/organizations/telemetry_destinations`, which registers an OpenTelemetry destination for an organization. It gives the destination a human-readable name. The value is a string from 1 to 255 characters long, or `null`, and a destination can be created without it.

```json
{
  "endpoint_url": "https://gateway.example.com",
  "workspaces": { "type": "all" },
  "display_name": "Staging collector"
}
```